`session.status_idle` and `session.status_terminated` are the two Claude Managed Agents events that can end a PHP streaming loop (beta SDK namespace), and they are treated differently. The idle event is a conditional exit: it counts only if its stop reason type is not `requires_action`, the value that means the session is waiting on the client. The terminated event is unconditional.

```php
foreach ($stream as $event) {
    if ($event->type === 'session.status_idle' && $event->stopReason->type !== 'requires_action') {
        break;
    }
    if ($event->type === 'session.status_terminated') {
        break;
    }
}
$stream->close();
```